Two people manage Claude Code policy at Omar's company. He maintains a managed settings file on developer laptops, and a colleague maintains server-managed settings. Omar added a key to his file to keep dynamic workflows off in sessions that go through an LLM gateway, a service that forwards model requests to a provider. He wonders whether one place is enough.

When an organization delivers managed settings from more than one source, the same key should be set in every one of them. Omar's colleague therefore adds it too.

This applies to either key:

- `disableWorkflows` set to `true` keeps dynamic workflows off, including in sessions where `ANTHROPIC_BASE_URL` points at a gateway.
- `allowedProviders` set to `["anthropic"]` makes Claude Code refuse to start sessions that use a gateway or a cloud provider such as Amazon Bedrock. It requires Claude Code v2.1.285 or later.